The builder of a wedding speech drafting app keeps one "problems" counter and can't decide what belongs in it. Some calls come back with status 429, while others succeed but deliver a toast that stops short.

The Claude Messages API reports these two cases through separate channels. An error is a failed request: processing went wrong, the HTTP status code is in the 4xx or 5xx range, and the response holds error details. A stop reason belongs to a successful request: the response contains a message, and the `stop_reason` field in its body says why generation stopped normally.

The 429 is therefore an error. The shortened toast is a successful response whose `stop_reason` may be `max_tokens`. Even a `refusal` from safety classifiers arrives as a normal HTTP 200 response. The app needs two checks, one on the status and one on `stop_reason`.